The monthly invoice for a museum audio-guide scriptwriter built on the Claude API fell by less than its eval harness predicted after a model migration. The developer suspects a bug in the comparison.

A difference in billing basis can explain the gap. A harness's token ledger may count cache reads and writes differently from the API, which bills exact token counts from the cache breakpoints. In one measured migration on a frontier-hard eval, the winning configuration read -43% against the old-model baseline on the harness ledger. Re-pricing both arms the way the API bills cached tokens moved that to about -40%.

Both figures are like-for-like comparisons, because each prices the two arms on one basis. The developer should check how the ledger prices cache reads and writes before quoting absolute costs, state the basis beside each figure, and treat same-basis ratios as sturdier than absolutes.